A high school history department head receives a batch of files for a primary-source lesson and wonders why they have names like `source_packet.docx` and how many files to expect for a given lesson.

The names come from the lesson's data file. In the `k12-lesson-plan-creation` skill (anthropics/k12-teacher-skills), the script `scripts/render_all.sh` reads `lesson.json` and writes one editable `.docx` for each entry in its `documents[]` array. Each file is named by that entry's `id`. Examples include `lesson_plan.docx`, `student_materials.docx`, `observation_template.docx` and `source_packet.docx`. The script is run as:

```bash
bash scripts/render_all.sh lesson.json "$OUTPUT_DIR"
```

Alongside the Word files it writes `.html` and `lesson.json` working files into `$OUTPUT_DIR`. The number of Word documents matches the number of `documents[]` entries, and the teacher sees only those Word documents.